A university's research computing group has dozens of pipelines written for the older major version of Apache Airflow. The engineer who maintains them has been told to move everything to the newer one and does not want to inspect each file unaided.

Among the key capabilities in its Claude marketplace listing, the Astronomer Data Agents plugin offers a guided Airflow 2-to-3 migration path. The listing says this path is powered by automated Ruff linting rules. Linting is the automatic checking of code against a set of rules, and Ruff is the tool whose rules the migration relies on.

To begin, the engineer can use the prompt that the listing suggests: "Migrate my Airflow 2 DAGs to Airflow 3". DAGs are Airflow's pipeline definitions. The plugin's skills are invoked automatically based on prompts like this one, and they can also be triggered directly.